**Will the image pulls go through the gateway too?**

The ski resort's lift-maintenance team has one sanctioned exit from its server network, and an engineer connecting their work-order system to Claude Enterprise assumes every outbound request will use it. She has drafted a long list of internal hosts that should bypass the gateway.

For an MCP tunnel stack behind an HTTP forward proxy, that list is unnecessary. Only the stack's connections to Anthropic use the forward proxy, so no `NO_PROXY` variable is needed. `HTTP_PROXY` should stay unset as well. The one variable to set is `HTTPS_PROXY`, on the setup component and on the tunnel client, with an address that starts with `http://`.

Her assumption fails in the other direction too. Outbound connections that aren't bound for Anthropic, image pulls among them, are not covered by that setting. Arranging a path for them is a separate prerequisite of the install.